**`content` suffix for a `wait` call cut short by the user**

With async tools on the Claude Messages API, Claude calls `wait` while slow tool calls run. If a user message ends the wait and a call stays running, Anthropic recommends appending a space and a fixed text to the wait answer's `content`. Below, the appended text starts at "If a message":

```json
{
  "type": "tool_result",
  "tool_use_id": "toolu_02",
  "content": "No news. The wait ended after 20 seconds. If a message from the user follows that you have not answered and it needs a tool call, make that call now. Otherwise write your reply in a response with no call, even if you can only say that the work is still running. Do not call wait in that response."
}
```